A contractor's engagement with an architecture studio has ended, and the office manager wants him off the studio's list of Claude members. The Claude platform's beta organization Users API handles this with Remove User, which removes a member from the organization:

```
DELETE /v1/organizations/users/{user_id}
```

The contractor's user ID goes in place of `{user_id}`. Remove User is the right choice here because the goal is to end his membership. The API's Sign Out User endpoint (`POST /v1/organizations/users/{user_id}/sign_out`) does a different job: it signs a member out of Claude everywhere but does not remove them from the organization, so the contractor would still be a member after that call.